**Cove: a visual workspace for thinking with AI**

Cove is a product in which a person thinks alongside an AI collaborator inside a visual workspace. Traditional chatbots and AI assistants are the point of contrast: Cove offers a canvas-like environment where ideas are explored visually and non-linearly, in a way meant to mimic natural thought processes. It is built on multiple Claude models.

The company was founded by veterans from Google Maps, Uber Eats and Stripe, who aim to create a new paradigm for human-AI interaction. Among its co-founders are Stephen Chau, Andy Szybalski, who is design lead, and Mike Chu, who is engineering lead.

The basic unit of the workspace is the card. A Cove session is not a single chat thread. When the user asks a question, the AI streams its answers into the workspace in the form of cards. The user can add cards as well, and these may hold text, tables, images, webpages or PDFs. Every element placed in the workspace becomes shared context, meaning material that both the user and the AI have in common as they work.

The projects that people bring to this canvas are both personal and professional. In the Cove customer case study published on claude.com, Chau says, "People come to Cove to collaborate with AI on a variety of personal and work projects." His examples include planning kids' birthday parties, building exercise and meal plans, working on business plans, finding sales prospects and designing home renovations.